Priya maintains a help bot for a gardening supply shop. She gave it a lookup function for current information, and now it reaches for that function even when a customer asks something it already knows.

Her bot runs on the Claude API with `tool_choice={"type": "auto"}`, the default setting for tool use, in which Claude decides for itself whether to call any of the tools provided. The Claude Cookbook "Tool choice" notebook (published May 15, 2024), which runs on Claude Haiku 5.5 (`claude-haiku-5-5`), warns that Claude can often be over-eager to call tools in this mode.

The remedy is a detailed prompt that helps Claude determine when to call a tool and when not to. Priya can start with these two system prompt lines from the notebook's web search example:

```
Answer as many questions as you can using your existing knowledge.
Only search the web for queries that you can not confidently answer.
```